**Monitoring for a stopped agent whose scripts keep going**

A monitor for Claude Managed Agents sessions with async tools has to handle an agent that stopped on a refusal or error while its scripts stayed open. The status can remain `running` with no further news, because the idle that would report a refusal might never arrive. Nudge such a session with a `user.message`, or end the scripts with a `user.interrupt`. Errors show up as `session.error` events. A refusal appears only on an idle, `requires_action` idles included, where the value to look for is `refusal` in `stop_details.type`.